**Q: First week with the Claude SDK, so bear with me. I have a schema for product listings and want replies in that shape. Which method do I actually call?**

You have two options for JSON outputs, the structured outputs feature that controls the format of Claude's reply.

The recommended one is `client.messages.parse()`. It validates the response against your schema automatically, so you don't write that step yourself.

The other is the ordinary `messages.create()` call, with the format supplied under `output_config`:

```
output_config: {format: {...}}
```

For a new project, start with `parse()`. In Python and TypeScript, be aware that `messages.parse()` raises an error when the JSON was cut short, and `parsed_output` is null when the response's `content` is empty.